**Inside the `mcp-tunnel` Deployment**

The `mcp-tunnel` Deployment, which Anthropic's Helm chart creates for a Claude Platform MCP tunnel (research preview), includes an `mcp-proxy` container and a `cloudflared` container. Their logs are what to check if end-to-end verification, a call to the tunnel URL from a Managed Agent session or the Messages API, does not succeed:

```bash
kubectl -n mcp-tunnel logs deploy/mcp-tunnel -c mcp-proxy
kubectl -n mcp-tunnel logs deploy/mcp-tunnel -c cloudflared
```